Every night a news archive tags thousands of articles with Claude through batch processing, all sharing one long system prompt. A few requests come back refused. The developer plans to collect a discount token from each refusal and submit those requests to another model in the next batch.

The token in that plan comes from fallback credit, a beta feature that lets a refused request be retried on another model without paying to cache the conversation twice. Batch processing takes no part in it in either direction. A refusal inside a batch returns no token, and a batch request can't redeem one, so budget those retries without the credit.

The token flow works with regular Messages API calls: send the `fallback-credit-2026-07-01` beta on the first request and on the retry, and put the refusal's `fallback_credit_token` on a retry sent within 5 minutes.